A solar installer's developer has a checklist for the key that will cover a Claude-based quote-drafting tool: create it in the Azure vault, restrict what it can do, and label it with the company's Anthropic organization. The developer expects three separate jobs.

One Bash command does all three when creating a customer-managed encryption key (CMEK) for Claude in Azure Key Vault:

```bash
az keyvault key create \
  --vault-name <your-vault-name> \
  --name <your-key-name> \
  --kty oct-HSM --size 256 \
  --ops wrapKey unwrapKey \
  --tags anthropic-org-<ORGANIZATION_UUID>=true
```

It makes a 256-bit AES key, which needs a Premium vault. `--ops` limits the key to wrapping and unwrapping, and `--tags` adds the organization tag, with the Anthropic organization ID in lowercase. The key name must be unused in the vault. For an RSA key, replace `--kty oct-HSM --size 256` with `--kty RSA-HSM --size 3072` in a Premium vault or `--kty RSA --size 3072` in any vault.